**Decision guide: choosing a skill in the Eon plugin for Claude**

The Eon plugin in the Claude marketplace contains five skills: `aws-onboarding`, `backup-policy-creation`, `cost-explorer-query`, `gcp-onboarding`, and `ransomware-remediation`. The questions below match a need to the skill whose listed description fits it.

**Are cloud accounts still to be connected to Eon?** For GCP accounts, the match is `gcp-onboarding`. It walks users through viewing the connections they already have, preparing the GCP environment, and connecting organizations, folders, or projects to the Eon platform. AWS accounts are handled separately by `aws-onboarding`.

**Is a new backup policy needed?** That task belongs to `backup-policy-creation`. The user is guided through picking the policy type, defining the resource selector, setting up schedules with their vaults and retention, and submitting the create request.

**Does someone want to know what was consumed or spent?** Eon customers' questions about cloud-resource consumption go to `cost-explorer-query`. It reports how many GB/month or USD/credits an account, project, or department spent on EC2, RDS, S3, Azure, or GCP storage, over any time range.

**Has a threat or anomaly been flagged?** Findings of ransomware, malware, or data anomalies are the subject of `ransomware-remediation`, which investigates them on Eon-protected resources. The skill also builds a remediation playbook, a plan for restoring the affected resources to their last verified-clean recovery point.